Two product-help bots at an elevator manufacturer reuse the same cached parts manual and see similar traffic, yet one bill shows $400 for cache reads and the other $100. The pricier bot runs on `claude-fable-5`, the cheaper on `claude-fable-5-1`.

Both read about 400 million cached tokens. Claude Fable 5 charges $1 per million tokens (MTok) for cache reads, four times the $0.25 on Claude Fable 5.1. Claude Mythos 5 (`claude-mythos-5`) has the same $1 rate. Apart from that, Claude Fable 5 and Claude Mythos 5 match Claude Fable 5.1 in tier, limits and per-token pricing.

The older bot can keep running, since both earlier models are still served and selectable by id. A move involves breaking API changes, which need checking first. For the third bot now being planned, `claude-fable-5-2` is the better pick.